The effort setting on Claude Platform comes before turning off thinking in the order of things to try. Reducing effort makes responses faster or cheaper, yet Claude keeps the option to think, meaning reason before answering, when an unusually hard request arrives. Turning thinking off on the Messages API gives up that option. It is also less widely available, since many models do not allow thinking to be turned off at all.